**Q: I've built single-agent tools already. Now I want several agents researching in parallel, and I want to see what each one is doing. Does Anthropic have a reference for that?**

The Research Agent demo in `anthropics/claude-agent-sdk-demos` covers both needs. Built on the Claude Agent SDK, it is a multi-agent research system that coordinates specialized subagents to research topics and generate comprehensive reports.

It breaks a research request into subtopics, spawns parallel researcher agents to search the web, and synthesizes their findings into detailed reports. For visibility, it also demonstrates detailed subagent activity tracking. Use it as a pattern to study on your own machine: the repository's demos are intended for local development only and shouldn't be deployed to production or used at scale.